Suppose a streamed Claude API turn starts a `write_file` call and is then refused mid-input. The `tool_use` block in that response may be cut short, so a Python manual tool loop must leave it unexecuted and exit. A finished turn and a text-only answer with no `tool_use` blocks also leave nothing to run. The stop reasons that trigger this exit are `refusal` and `end_turn`.

```python
tool_uses = [b for b in response.content if b.type == "tool_use"]
if response.stop_reason in ("end_turn", "refusal") or not tool_uses:
    # nothing to run; a refusal can cut a tool_use off mid-input
    break
```